A graduate student writing about technology management is puzzled by a pattern in her reading. Software that satisfied regulators when it was built can fall short years later, even though nobody changed it. She wants a clear statement of why.

Anthropic's Code Modernization Playbook offers one in its discussion of rising technical debt and security risks. The guide says compliance requirements continue to evolve while legacy systems remain static. The result, in its words, is "an ever-widening gap between what regulations demand and what systems can deliver." On this account, the lack of change is itself the problem, since the rules move and the old system does not. The playbook adds that organizations end up trapped between fear of change and the escalating risk of keeping the status quo amid increasing cyber threats and regulatory scrutiny.